**Needing more than about 500 file calls a minute**

A bulk job that uploads or deletes many files on the Claude API has to fit within roughly 500 requests per minute, the ceiling on file-related calls. When a workload needs more throughput than that, the route is an email to Anthropic sales at sales@anthropic.com asking for an increase to the Files API rate limit.